Each ambiguity raised by the Brand Voice plugin, which Tribe AI built for Claude Cowork, comes with a recommendation attached, so a team can confirm or override it. A divergence between the stated brand and the practiced brand is one case that triggers this. The plugin calls these items open questions, and Tribe AI's key design decision is to treat them as "a feature, not a failure."